**Building up a Claude Managed Agents network policy one requirement at a time**

A Managed Agents environment is a reusable template for session containers, so a team can maintain one for each use case, for instance a web development environment alongside a data visualization one, each with its own package set. This walkthrough grows the network policy of the web development environment.

**Stage 1: nothing allowed.** All three opt-in fields of the `limited` policy are optional, so the shortest form is valid:

```json
{ "networking": { "type": "limited" } }
```

Access is denied by default. `allow_package_managers` and `allow_mcp_servers` are both `false`, and `allowed_hosts` names no host.

**Stage 2: dependencies.** The project installs from npm, so `allow_package_managers` becomes `true`.

**Stage 3: MCP servers.** The agent gains an MCP server for its issue tracker. Creating a session at this point fails with a 400, and the error names the blocked hosts. Either remedy works: add each MCP server domain to `allowed_hosts`, or set `allow_mcp_servers: true`. The team picks the flag, which permits the agent's configured endpoints without listing them.

**Stage 4: a backend.** The site under development calls one API, so its hostname goes into `allowed_hosts`. The finished policy:

```json
{
  "networking": {
    "type": "limited",
    "allow_package_managers": true,
    "allow_mcp_servers": true,
    "allowed_hosts": ["api.example.com"]
  }
}
```

The container can now reach package registries, the agent's MCP servers and `api.example.com`. That last host is also available to the `web_search` and `web_fetch` tools, because `allowed_hosts` applies to them under `limited` networking.

The data visualization environment is a separate template, so it takes on only the fields that its own jobs require.